A release is due tomorrow, and Elena, a product manager for a fitness app, has only the id of the test case that covers checkout. She doesn't know the other settings a run normally needs. The create-test-run skill in the Kobiton Testing plugin, from the Claude marketplace, covers this situation. It creates a Kobiton test run from either a test case or a test suite, and afterwards it offers to monitor the run. When the user supplies only partial details, or just a test case id as Elena does, the skill tells Claude to fill in the remaining details with sensible defaults. Elena can therefore give Claude the id alone, have the run created on Kobiton, and accept the offer to watch it.